**A helper function that enables citations only on PDFs**

*Our request builder sets the citations flag for PDF attachments and leaves it off for text notes. Both can end up in one Claude call. Any problem?*

That design breaks a rule of the Claude API's citations feature. A single request can't contain some documents with citations enabled and others without. The setting is made per document, so `citations.enabled=true` has to be present on each of them. Change the builder so that it decides once per request and applies the result to every document block, whatever the format. In Python, that means each block carries this entry:

```python
"citations": {"enabled": True},
```

Nothing is lost by including the notes, because plain text is a supported format for citations along with PDFs and custom content documents.